**Q: I recall that teams were making their own domain-specific agents on the Claude Code SDK in 2025. Is that right?**

Yes, that matches what Anthropic reported. Its guide "Scaling agentic coding across your organization," which reflects insights as of August 2025, said teams were building specialized agents on top of agentic coding platforms, and it named the Claude Code SDK as one such platform. The guide described the results as domain-specific AI assistants that understand a team's unique technical challenges and business requirements. Among its illustrations are an agent for a specific technology transition, such as moving mainframe COBOL to containerized microservices, and an agent that audits a codebase for regulatory compliance issues.